Diego's logistics company routes every Claude Code runner through a single container, and he wants a second copy. He assumes he'll need another key and separate certificates for it.

The self-hosted Agent Proxy (public beta) can run in Kubernetes as one replica or several, and replicas can share one Agent Proxy key. More copies are worth considering, because a runner that registers through the proxy can't start, and its API calls fail, while the proxy is down.

A Claude Code session can reach any replica behind the Kubernetes Service or load balancer, so separate certificates are the wrong plan. Diego gives every replica the same:

- interception certificate authority (CA) and listener certificate
- proxy settings
- secrets file
- request hook

If he uses `/readyz` as the readiness probe, he also omits the Service's `publishNotReadyAddresses` field once several replicas run.